After a Zoom Meeting SDK app on Windows asks for permission to record locally by calling `RequestLocalRecordingPrivilege()`, the request may be granted, denied or time out. These outcomes appear as `LocalRecordingRequestStatus_Granted`, `LocalRecordingRequestStatus_Denied` and `LocalRecordingRequestStatus_Timeout`, values of `RequestLocalRecordingStatus`. The partner-built Zoom plugin's local recording guide shows the answer reaching the recording event listener in `onLocalRecordingPrivilegeRequestStatus`.

```cpp
// Result of RequestLocalRecordingPrivilege()
virtual void onLocalRecordingPrivilegeRequestStatus(
    ZOOMSDK::RequestLocalRecordingStatus status
) override;
```